New certificate files are on disk at a furniture retailer, yet nobody can tell whether the running service has picked them up. The team is replacing the certificate authority (CA) of a Claude Enterprise MCP tunnel on Docker Compose, and the `openssl verify` check already printed `OK`. The proxy's log gives the answer. From the deployment directory, they rerun this command:

```bash
docker compose logs --since 1h mcp-proxy
```

They are looking for `TLS certificate reloaded` stamped with a time later than the setup run; an earlier entry doesn't count. If 2 minutes go by without such a line, they create the proxy and tunnel client containers again instead. The retailer also added two more hosts to this install, so the new certificate must be copied to each of them.